**Feature brief: filling in a catalog record for Claude citations**

An internal catalog of third-party features asks for four fields per entry. This is the completed record for citations on Claude Platform, with a note on how each field was worded.

**What it does.** Grounds Claude's answers in documents supplied with the request and returns the exact passages behind each claim, so that answers can be verified and sources shown to users.

**Where it is offered.** In the Messages API, for all models, on the Claude API, Microsoft Foundry, Claude Platform on AWS, Amazon Bedrock, Amazon Bedrock (bedrock-runtime), Claude Models on Google Cloud (Anthropic managed) and Claude Models on Google Cloud (Google managed). Not available in Managed Agents.
*Note:* An entry reading "Claude API only" would be wrong, since six further platforms carry the feature. Google Cloud is written out twice on purpose. The Anthropic managed and Google managed forms are separate entries, and each one supports citations on all models through the Messages API.

**Zero data retention (ZDR).** Eligible; restrictions apply to Covered Models.
*Note:* The second clause stays in the field. Citations can be used under ZDR, but a bare "yes" would drop the Covered Models exception.

**HIPAA readiness.** Eligible; applicable endpoint `/v1/messages`.
*Note:* The status itself has no qualifier. The endpoint is recorded beside it because it is the one named for the data handling of citations, and it holds for the ZDR field as well.